# Glossary: the five error codes of Message Threads

Message Threads (beta header `message-threads-2026-08-12`, sent on every request of a thread) let the Messages API keep a conversation on the server for a short time. The `thread` field on `POST /v1/messages` turns the feature on.

**Create request.** The full `messages`, `system` and `tools`, plus `"thread": {"type": "create"}`.

**Continue request.** Only the new messages, plus `"thread": {"type": "continue", "previous_message_id": "<previous response id>"}`.

**Replay.** Sending the full conversation from your own copy in a new create request.

**`thread_not_found` (404).** The API cannot continue the thread and does not say why. No other thread error code uses status 404. The remedy is a replay.

**`thread_fingerprint_mismatch` (400).** A fixed field, such as the top-level `cache_control`, differs between requests of the thread. Send the fixed fields unchanged, or begin a new thread.

**`thread_already_continued` (400).** Each response `id` can be continued once. Point `previous_message_id` at the latest response `id`, and replay if that response never arrived.

**`thread_continue_in_flight` (400).** Another request on the thread is still running. Either let it finish and continue from the `id` that it returns, or replay.

**`thread_unsupported_request` (400).** The request uses something that threads can't take. Remove that feature or drop `thread` from the request.

**Shared property.** All five codes are returned before the model runs. The rejected request uses no tokens, and the stored thread is exactly as it was before the request arrived.